**Insufficient-scope response in the MCP Inspector**

**Insufficient-scope response** is one of the per-server OAuth Settings in the MCP Inspector web client, reached through Server Settings. It decides what the Inspector does when a request comes back with `403 insufficient_scope`. There are two possible outcomes: the response triggers step-up authorization, or the error is surfaced.